A game developer named Kofi is writing a small script that should post "build box needs you" to his team chat whenever Claude stops working on the studio's Linux machine. He doesn't know which account will run the script or how it learns what happened.

Kofi works in Claude Desktop SSH remote sessions, where the Claude Code engine runs on the host, and his script fits as a hook, a command that the engine runs on an event. The engine runs the script as the SSH user and passes the event as JSON on standard input. Fields include `hook_event_name`, `session_id`, and `cwd`, enough to say which event fired, in which session and folder. The `Stop` event also carries Claude's last message, so Kofi's script should forward only the fields that the alert needs instead of passing along the whole JSON input.